`system_rerendered` (kind `system_changed`) is a preserved-thinking prefix break on the Claude API: the conversation before a replayed `thinking` block no longer matches what its `signature` recorded because the system prompt was rebuilt. Typical per-request content behind it includes the time, cwd, an account line, memory or instruction files, flags and version strings. The fix has four parts: render the prompt once, store its bytes with the conversation and replay them, put per-session facts in the first turn, and send changes as appended `role: "system"` messages on models that accept them.